Two questions settle which procedure fits a move to Claude Sonnet 5.6. First, does the workload run on Claude Managed Agents? If so, follow that product's steps for moving an agent to a new model, because the Claude Sonnet 5.6 migration steps address Messages API code. Second, for Messages API code, which model is it leaving? A Sonnet model that predates Claude Sonnet 4, for instance Claude Sonnet 3.7, uses the steps written for Claude Sonnet 4 (`claude-sonnet-4-20250514`).